**Does Cox run everything on one Claude model?**

It does not. Cox Communications picks the Claude model according to the task, and it does so to keep costs down. Anthropic's June 29, 2026 case study lays out the split: Haiku handles retrieval and summarization, Opus takes the heaviest reasoning, and Sonnet covers the work in between. The case study mentions this practice while describing Cox's data products, which began with a pipeline that uses Claude to research and verify sales leads. It names the three model families without giving version numbers.